Answering "what should we reorder?" costs a brewery's inventory agent a long chain of Claude API calls. It asks which site the manager runs, pages through stock a few rows at a time, and totals quantities step by step.

A loop slowed by many model calls has four levers:

1. Move steps to code, such as the totals.
2. Use programmatic tool calling.
3. Prefetch what the application already knows, such as the manager's site. A prefetch can delay the first visible output.
4. Return more per call, such as larger pages of stock. Bigger pages add input tokens.

Each of these changes what the model sees or writes across the task, so the whole eval is the route for testing it. The developer runs the current loop and the changed loop on the same tasks in the same run.